The `index` field on content block events shows the order of reasoning and answer in a Claude Messages API stream. In an example `claude-opus-5-6` response where Claude thinks, the `thinking` block has index 0 and the `text` block has index 1. Each block is opened and closed by its own events, shown here without the deltas between them:

```sse
data: {"type": "content_block_start", "index": 0, "content_block": {"type": "thinking", "thinking": "", "signature": ""}}
data: {"type": "content_block_stop", "index": 0}
data: {"type": "content_block_start", "index": 1, "content_block": {"type": "text", "text": ""}}
data: {"type": "content_block_stop", "index": 1}
```

This layout applies only when Claude thinks, which adaptive thinking leaves up to Claude.